The MCP Registry, the official metadata repository for public Model Context Protocol servers, points to packages hosted in package registries, services like npm, PyPI, and Docker Hub that store code and binaries. Support for additional package registries may be added in the future, depending on community demand. Someone interested in building support for a package registry is invited to open an issue at https://github.com/modelcontextprotocol/registry. The MCP Registry is in preview.